The tres-ledger-link skill in the TRES Finance plugin for Claude Code directs Claude to find the organization's subdomain itself, without asking the user. The value comes from the MCP `get_viewer` query, whose returned `orgName` becomes the subdomain in `https://<org-subdomain>.tres.finance/ledger`:

```graphql
query { viewer { orgName } }
```

Claude is also told to state the chosen subdomain in its final message, so that the user can correct it in one shot if it turns out to be wrong.